**A batch job and a chat backend on Azure, both calling Claude. One federation rule or two?**

If each has its own managed identity, create two. In Anthropic's Workload Identity Federation, a federation rule matches the claims of a Microsoft Entra token and allows it to be exchanged for an Anthropic access token. Write one rule per managed identity, with `claims.oid` set to that identity's full object ID.

The benefit appears when access must be revoked. If the batch job's Entra token leaks, you disable the batch job's rule and the chat backend keeps working. A single rule that authorized both identities could not be disabled without cutting off both services.